Priya maintains a support bot that answers from her company's help articles, and the right article often lands third or fourth in the search results. She wants evidence that a second sorting pass is worth building. The Claude Cookbook guide "Retrieval augmented generation" (published July 2, 2024) tested this. Its Level 3 pipeline combines summary indexing with re-ranking by Claude. Over 100 evaluation items, the recorded run ended with average precision 0.4367, average recall 0.6933 and average Mean Reciprocal Rank (MRR) 0.8650. The basic RAG pipeline scored about 0.43, 0.66 and 0.74, so MRR moved the most. That run used Claude 3 Haiku for generation and Claude 3.5 Sonnet as the judge. Priya should expect different absolute values on current models and measure her own pipeline.